Every month, the developer of a birdwatching log app runs a separate "tidy up" session after her Claude Fable 5.2 agent adds features. She would prefer that the structure improve during the feature work itself.

One line in the prompt is meant for this goal:

```text
You are the owner and long-term maintainer of this codebase, and its design is up to you.
```

Telling Claude Fable 5.2 that the code is its own makes it much more likely to fold duplicated code into one shared function as it works.

The line doesn't belong in every prompt. When the user owns the code and wants it changed as little as possible, omit it. If she adds the line to the system prompt, she should do so in new conversations only, because resuming a stored conversation after changing `system` can fail with a 400 error on Claude Fable 5.2.